**New to Foundry here. Ours is the kind hosted on Anthropic. What can go faster, and what do I point my requests at?**

Two models qualify. Microsoft Foundry (hosted on Anthropic) has fast mode available through the Messages API for Claude Fable 5.2 and Claude Mythos 5.2. Fast mode means the same model with up to 2.5x higher output tokens per second, at premium pricing.

On Foundry, each fast version has a separate model ID with a `-fast` suffix. For Claude Fable 5.2, that ID is `claude-fable-5-2-fast`. Point your requests at a deployment of the fast mode model, and don't include `speed`, because the deployment determines the speed. To go back to standard speed, for instance after a rate limit error, send the request to a deployment of the standard model.